Two teams at a water utility want their Claude assistants to find functions on demand. The metering team's functions have systematic names. The customer letters team has wordy descriptions and no naming scheme. They ask whether one search style must serve both.

Claude Platform's tool search tool comes in two variants, both available on Claude 4.5 and later models, so each team can choose its own. They differ in how Claude phrases the search.

With the regex variant, Claude constructs regex patterns:

```json
{
  "type": "tool_search_tool_regex_20251119",
  "name": "tool_search_tool_regex"
}
```

With the BM25 variant, Claude uses natural language queries:

```json
{
  "type": "tool_search_tool_bm25_20251119",
  "name": "tool_search_tool_bm25"
}
```

The chosen entry goes in the request's `tools` array next to the function definitions, with `defer_loading: true` on those that should load on demand.